**Nobody pays for our language-practice app, which runs Claude through our Google Cloud project. No revenue means no customers, so I pick Internal use when linking, right?**

Pick **Customer use**. When Anthropic's Verification Portal asks what an AWS account or Google Cloud project is used for, the answer depends on who uses the product, and price plays no part. A product or service that people outside your business use counts as **Customer use**, even if it's free.

**Internal use** covers assistants, coding help, or data analysis for you or your team, which doesn't describe an app for the public. Answer carefully, because changing it later takes Anthropic support. If your team also uses Claude for its own work, keep internal use and customer use in separate accounts.